Hannah's Go command-line tool shows what a research agent is doing by fetching the session's event list in a loop with a sleep between requests. She wants a continuous feed in place of the timer.

The Anthropic Go SDK streams a session's events with the beta method `client.Beta.Sessions.Events.StreamEvents`, which calls GET /v1/sessions/{session_id}/events/stream. Its arguments are a context, the session's ID and an `anthropic.BetaSessionEventStreamParams` value.

```go
// params is an anthropic.BetaSessionEventStreamParams
stream := client.Beta.Sessions.Events.StreamEvents(ctx, sessionID, params)
```

The signature differs from the neighboring `List` and `Send` methods, which return a result and an `error`. `StreamEvents` returns a single value, `*ssestream.Stream[anthropic.BetaManagedAgentsStreamSessionEventsUnion]`, with no second `error`. If Hannah writes `stream, err :=` out of habit, the program will not compile, so she assigns the result to one variable.